**How data gets lost in a Docker Compose upgrade of self-hosted Claude Managed Agents**

The `-v` option of `docker compose down` deletes the database of a self-hosted Claude Managed Agents stack. The upgrade procedure uses `docker compose down` to stop the old release, and it must be run without that option.

The switch takes two commands. In both, `<new-directory>` is the full path of the `compose` directory in the new release's archive. The first runs from the old Compose directory. It checks that the new `.env` exists and then stops the old stack:

```bash
ls "<new-directory>/.env" && docker compose down
```

The second builds and starts the new stack, and it waits until the server is healthy:

```bash
cd "<new-directory>" && docker compose up --build -d
```

The risk continues after the switch. The old directory does not manage a retired copy of the deployment. Both directories control one and the same stack, so running `docker compose down -v` in the old directory as cleanup deletes the live database, just as it would in the new directory.

Recovery depends on the encrypted backup made before the switch. That file can be restored only with the private key, `cma-backup.agekey`, which is stored apart from the backups. A restore also loses everything written after the backup was made.

A working upgrade is confirmed by starting a session and asking the agent to run a command. If it runs, clients may send messages again. If the new release fails to start or the command fails to run, the next step is troubleshooting, followed by a rollback when the cause can't be fixed.